**If the cap is 1,000 entries, why did Get Bundle Repositories just hand me 1,150, and is that Claude Tag Bundle now stuck?**

It isn't stuck. A Bundle filled in claude.ai can hold more than 1,000 entries in a repository list, and the Claude Tag API (beta, Claude Enterprise organizations only) lets you read such a list, send it back, and remove entries from it.

The limit matters once you add an entry: the same request must bring the list down to 1,000. For your 1,150 entries, adding one repository means removing at least 151 existing ones in that Update Bundle Repositories call. Otherwise the request returns `400` with `repository_limit_exceeded`. An `owner/*` entry counts once toward the 1,000.